Someone with no Claude account yet can start directly on a paid individual plan while registering. After going to claude.ai and creating an account, the person reaches onboarding, where the Max plan is one of the options to select. To finish subscribing to Claude Max, the new user picks the 5x or 20x usage tier, supplies payment details, and confirms.